A developer at a furniture retailer sees her inventory lookup come back empty now and then. To learn what Claude actually passed in, she has put print statements at the top of every tool function.

Claude's OpenTelemetry tool spans (`anthropic.tool_use`, `anthropic.mcp_tool_use` and `anthropic.custom_tool_use`), emitted by the Claude API and the Anthropic SDK, define an attribute for this. `gen_ai.tool.call.arguments` holds the tool use's `input`, and it is one of the attributes marked Content.

The attribute's type is `string`, not a nested object. The string contains JSON that follows the OpenTelemetry `ToolCallArguments` schema, so she parses it before reading individual arguments. For her own tool, the span to open is `anthropic.custom_tool_use <tool>`, which only the SDK emits, when a tool runner runs the tool.